Lena, a data analyst at a Claude Enterprise organization, loads role records into a spreadsheet. Her import step expects dates as plain numbers, and the two date columns keep failing.

The records come from the Get RBAC Role endpoint of the Claude API, `GET /v1/organizations/rbac_roles/{rbac_role_id}`, which fetches one role by ID and serves Claude Enterprise organizations only. In the example response for that endpoint, both date fields are strings holding a timestamp:

```json
{
  "created_at": "2024-10-30T23:58:27.427722Z",
  "updated_at": "2024-10-30T23:58:27.427722Z"
}
```

Each value has a date, the letter `T`, a time with six digits after the seconds, and a closing `Z`. Lena changes her import so that `created_at` and `updated_at` are read as text in that form and parsed into dates afterwards.